A gateway developer is asked to make his logs linkable to Claude for PowerPoint traces, because his colleagues sign in without Claude accounts or Claude for Government, and the spans name nobody. He is unsure where in the response to find the value he should log.

Model responses to the Claude for M365 add-in are streamed. The message `id` arrives near the start of the stream, in the `message_start` event, so his logging should capture it from there. That `id` is the value matching `request_id` on a completed `agent.stream` span, the record of a model call sent to the custom OpenTelemetry collector.

Recording the `id` is one of two requirements. The gateway logs, or the cloud provider's logs when the add-in connects directly, must also identify each user. If everyone shares one gateway token, that token alone does not reveal who made the request.